A warehouse-robot scheduling tool wraps its whole renewal step, network call and save together, in one "try again" loop. When the save fails, the loop repeats the network call with the old refresh token. Under Linked billing (Claude Platform OAuth, a beta service), that token was already replaced, and resending it can end the customer's link.

After a successful refresh, retry only the write and never refresh again. Anthropic's Python refresh sample makes up to 5 attempts, sleeping 1, 2, 4, and 8 seconds between them:

```python
for attempt in range(5):
    try:
        save_tokens(connection_id, tokens)  # your secret store write
        return tokens.access_token, tokens.expires_at
    except OSError:  # your secret store's error type
        if attempt < 4:
            time.sleep(2**attempt)
```

`OSError` is a stand-in, so swap in the exception that your secret store raises. If all five writes fail, the sample raises `RefreshOnHoldError`, its signal that the old token must not go out again, with `new_tokens` set to the tokens that you must store.